**The test turn completed, but no verdict was recorded**

An Auto mode test in Claude Desktop can finish normally without the provider behind your LLM gateway ruling on any action. The diagnostic report then shows just a `requested` line for `cli_api_auto_mode_server_check`. Your gateway's logs decide the next step. A `500` or `502` on a review request calls for the `beta_rejected` steps: if the gateway refused, have it accept both `dangerous-tool-use` beta values and the `safeguards` field, and if the provider refused, use a provider and model that run the review. Clean logs mean retrying in a new session with a reviewed action, such as fetching a web page.